When an agent on Claude Managed Agents (beta) acts in a way you didn't expect, a failing tool is a frequent cause, so go through its tool results. Failures per tool are visible in the Claude Console: open the session viewer, then the **Tools** tab of the Inspector panel. Errors reported by the session itself are found among its events, under the type `session.error`.